**`mcp_resource_to_content` in the Anthropic Python SDK**

`mcp_resource_to_content(resource)`, from `anthropic.lib.tools.mcp`, converts a Model Context Protocol (MCP) resource into a Claude API content block. Its input is the result of `read_resource` on an MCP client you manage. The returned block goes in the user message's `content` list, where it can sit beside other blocks such as a text instruction. Here `client` is `AsyncAnthropic()` and `mcp_client` is an initialized `ClientSession`.

```python
from anthropic.lib.tools.mcp import mcp_resource_to_content

resource = await mcp_client.read_resource(uri="file:///path/to/doc.txt")
response = await client.beta.messages.create(
    model="claude-opus-5-6",
    max_tokens=1024,
    messages=[
        {
            "role": "user",
            "content": [
                mcp_resource_to_content(resource),
                {"type": "text", "text": "Summarize this document"},
            ],
        }
    ],
)
```